**Isn't a subagent's description just a label for humans? Mine says "helper" and Claude never picks it.**

The description does real work in the Claude Agent SDK: Claude matches tasks to subagents with it. If Claude handles tasks directly rather than delegating, rewrite the description to spell out exactly when the subagent should be used. In Python:

```python
AgentDefinition(
    description="Use for static code analysis and architecture review",
    prompt="You are a code architecture analyst. Suggest improvements without making changes.",
    tools=["Read", "Grep", "Glob"],
)
```

A word like "helper" gives Claude nothing to compare a task against. When you want a particular subagent for one request, you can also mention it by name in your prompt.